**Q: Our prompt-budgeting code needs a context limit per Claude model on Microsoft Foundry. Do I have to build a big lookup table?**

A default and two exceptions cover it. On Microsoft Foundry, every available Claude model has a 1M-token context window apart from this pair, which has 200k tokens:

- Claude Haiku 4.5 (`claude-haiku-4-5`)
- Claude Opus 4.5 (`claude-opus-4-5`), which is deprecated

So Claude Haiku 5.5, Claude Sonnet 4.6, and Claude Opus 4.6 all get the 1M-token window there. One caution for your lookup: Foundry requests carry the deployment name in `model`, and a custom deployment name may differ from the model ID. Key the limit on the model behind each deployment.